`mcd-coverage` is the fetch kind that the anthropics/healthcare fraud-detection skill assigns to exports from the Medicare Coverage Database (MCD). It brings in coverage Articles, LCDs and NCDs, which map HCPCS codes to ICD-10 codes, as the tables `article_x_*`, `lcd*` and `ncd_*`. Detector D4 uses these tables. The three exports are updated on a rolling basis, and each is a zip nested inside another zip:

```
downloads.cms.gov/medicare-coverage-database/downloads/exports/{current_article,all_lcd,ncd}.zip
```